**Q: Can't find the `Authorization` or token field on the MCP server entry for my managed agent. Did I miss an option? Using Go.**

You didn't miss anything. In Claude Managed Agents (beta, under `client.Beta` in the Go SDK), the MCP server entry on an agent carries no auth. It identifies the server and stops there:

```go
MCPServers: []anthropic.BetaManagedAgentsURLMCPServerParams{{
    Name: "github",
    URL:  "https://api.githubcopilot.com/mcp/",
}},
```

The credential goes in a vault, a separate object created with `client.Beta.Vaults.New` and filled with `client.Beta.Vaults.Credentials.New`. An OAuth credential there records which server it belongs to in its `MCPServerURL` field. When you create a session, you pass the vault's ID in `VaultIDs`, and that is how the credentials for the declared server reach the session while the agent definition stays free of secrets.